`metadata` in the beta Update Agent endpoint for Claude Managed Agents on Amazon Bedrock is a map that describes changes to the agent's metadata. A key set to a string is added or replaced, and a key set to null is deleted. Omitting `metadata` keeps the metadata as it is. The stored metadata is limited to 16 keys of up to 64 characters each, with values of up to 512 characters. The field as a whole should not be set to null. This body sets the key `foo`:

```json
{"metadata": {"foo": "bar"}}
```